A café owner's assistant is scripting a price grid onto a Notion page, with item, size and price, and suspects that the owner will later ask for a fourth column.

That decision should come first. In the Notion API reference in Anthropic's claude-tag-plugins repository (notion-api skill), a `table` block takes `{table_width, has_column_header, has_row_header}`, and `table_width` cannot be changed after creation. The rows are child blocks of type `table_row`, each with `{cells: [[rich_text...], ...]}`. There is one inner array per column, and the length of `cells` must equal `table_width`. A row for a table with a `table_width` of 3 looks like this:

```json
{"type": "table_row", "table_row": {"cells": [
  [{"text": {"content": "Latte"}}],
  [{"text": {"content": "Large"}}],
  [{"text": {"content": "4.50"}}]
]}}
```